After several false starts, a QA engineer named Ilse has settled on a way to test her team's API and to build fake data. She wants later Claude sessions to reuse that method when they write tests.

Testing approaches that worked are one of the things the claude-md-improver skill's update guidelines recommend recording in a project's CLAUDE.md file, because doing so establishes patterns that work. The skill comes with Anthropic's CLAUDE.md Management plugin. Its example names the test helper to use for API endpoints and prefers factory functions to inline mocks:

```markdown
## Testing

For API endpoints: Use `supertest` with the test helper in `tests/setup.ts`
Mocking: Factory functions in `tests/factories/` (not inline mocks)
```

Ilse's entry does the same job: it names her tool, gives the path to her helper, and states which mocking style the project uses.